A replacement Admin API key on Claude Platform has no creation process of its own. You make it the same way as any new key for your type of organization. A Claude Console organization creates another Console Admin API key. A Claude Enterprise organization creates another Enterprise Admin API key in claude.ai, on the API settings page, with **Create key** in the **Keys** section. One exception applies: replacing a key that also reads other organizations follows the rules for keys under Centralized Management.